**Sharing one Google Cloud project between Anthropic organizations under EFS**

Two Anthropic organizations might want their Enterprise Frontier Safeguards (beta) buckets in the same Google Cloud project. Do that only after accepting who gains access. Project-level roles cover all the project's buckets, and Transcripts and Safety Case files are stored unsealed, so downloading one is all it takes to read it. The ability to download comes with the Viewer role on the project. Modifying or deleting objects is additionally open to anyone who has the Editor or Owner role.